Switching agents partway through a project, or passing unfinished work along, calls for a handoff that one side prepares and the other receives. The XMemo memory plugin in the Claude marketplace covers both sides, whether the transfer is between Claude sessions or among compatible AI agents; its listing gives Claude, Codex, GitHub Copilot, and Kiro as examples. The skill responsible is `handoff-work`.